When a member of a Claude Enterprise organization uploads a personal skill, edits it later, or saves a skill with Claude, each of those actions produces a version that Claude checks for signs of misuse. The check on saved skills applies to the members whose uploads are scanned, and organizations with custom roles get to decide whose uploads those are. This coverage of members' own additions is part of skill and plugin security scanning.